**Q: Experienced user here. Am I right that a later step of the clinical-trial-protocol-skill is meant to work without the chat history from earlier steps?**

Yes. Step independence is a design goal of the clinical-trial-protocol-skill in the anthropics/life-sciences repository. Each subskill, meaning the markdown instruction file for a single step, is designed with four properties. It reads only from waypoint files (the JSON and markdown files saved in `waypoints/`) and not from conversation history. It produces complete output in a single execution. It does not depend on conversation context from previous steps. It can be run standalone. By that design, what a later step takes from earlier ones is whatever was saved in the waypoint files.